# Claude Code on Bedrock, Vertex AI, Foundry and gateways: the July 2026 changes

Two consecutive Claude Code releases in July 2026 changed how the tool behaved for teams that reach Claude through a cloud provider or a gateway.

**Auto mode.** Auto mode is a Claude Code permission mode that relies on a permission classifier. Before version 2.1.207 (July 11, 2026), users on Bedrock, Vertex AI and Foundry had to opt in with `CLAUDE_CODE_ENABLE_AUTO_MODE`. That release dropped the opt-in on those three platforms. The control moved to the opposite side: anyone who did not want auto mode could disable it through `disableAutoMode` in settings.

**Default model.** Version 2.1.207 also made Claude Opus 4.8 the default model on Bedrock, Vertex and Claude Platform on AWS. The two platform lists overlap but are not identical. Bedrock and Vertex received both changes, Foundry appeared only in the auto mode change, and Claude Platform on AWS appeared only in the default model change.

**Startup on Bedrock.** Two days earlier, version 2.1.206 (July 9, 2026) fixed a hang at startup that could last several minutes. It affected Bedrock users who had an `awsCredentialExport` helper and worked on networks with restricted egress, meaning networks that limit outbound traffic.

**Gateway sign-in.** Version 2.1.206 also extended the `/login` command so that it supported Anthropic-operated public gateway endpoints.

To see whether an installation includes these changes, print its version:

```bash
claude --version
```

A result of 2.1.206 includes the Bedrock fix and the `/login` support. The auto mode and default model changes arrived with 2.1.207.